**Organization settings > Models as the single place for the default model**

Organization settings > Models is where a Claude Enterprise organization chooses the default model that new conversations start on. Anthropic recommends setting the default there alone, and not also in Claude Code managed settings, for consistent behavior across all Claude Code surfaces. A `model` setting in `managed-settings.json` overrides the organization's default in Claude Code CLI and IDE, and that file applies only to sessions on devices that have it.